Operating EBITDA in a data pack leaves out gains and losses from selling assets, while impairment charges come out only when truly non-recurring. If the assets in question generated operating income, revenue needs adjusting as well, and the workbook records what was sold or impaired along with the reason. This handling of asset sales or impairments is specified in datapack-builder, a skill in Anthropic's investment-banking plugin within the financial-services GitHub repository.